When the security scan in a third-party (3P) Claude Desktop deployment blocks a skill or plugin that the organization wants to permit, there is a way to allow that item. The user copies the fingerprint from the item that was blocked, and the administrator reads its files first and only then records the fingerprint. The place for it is `skillScanningAllowedFingerprints`, a setting introduced in v20.24353.0 on 2027-01-05.